# Interview Question with Model Answer: The Batch Job That Never Finishes

**Question.** A nightly Python job uses Claude Managed Agents (beta, header `managed-agents-2026-04-01`). It polls a session with the code below, waits for `terminated`, and then plans to update the session's tools for a second phase. What is wrong?

```python
retrieved = client.beta.sessions.retrieve(session.id)
print(f"Status: {retrieved.status}")
```

**Model answer.** The retrieval call is fine, but the target status is mistaken. A session that completes its work goes to `idle`. `terminated` appears only after an unrecoverable error or archiving, so a successful night never produces it.

**Follow-up: is switching to `idle` enough?** No. A session may be `idle` while a workflow run remains open, so the job also has to account for open runs before declaring the work done. An open run, running or paused, causes the tool update to return a 400 error.

**Follow-up: could the job force matters with `user.interrupt`?** That event, sent by itself, brings a `running` session to `idle`, which is one requirement for the update. It does not end a workflow run, so a blocked update stays blocked. It can also destroy progress: with async tools, `running` may mean only that the agent is waiting, and the interrupt ends the awaited work.

**Follow-up: what clears the runs?** Either a `user.message` asking the agent to stop its runs, or waiting until all of them have ended.